# How to Check a Proposed Practice with policy-monitor

Direct query mode of the policy-monitor skill, part of the privacy-legal plugin in anthropics/claude-for-legal, compares a practice that a team is proposing with the current privacy policy.

**1. Describe the practice as the argument.**

```
/privacy-legal:policy-monitor "We want to start using behavioral data to personalize onboarding emails"
```

**2. Cover what the skill looks for.** It tells Claude to extract six things from your description: what data is collected or processed, the purpose, who else is involved (vendors, partners, third parties), who the data subjects are, whether any decision-making is automated, and whether any new disclosure to data subjects is required.

**3. Answer one question if asked.** This mode is meant to be fast. When a description is vague, the skill directs Claude to ask a single clarifying question before proceeding, not to run a long intake.

**4. Review the policy diff.** Six checks are run against the policy: data categories, purposes, third parties / subprocessors, retention, user rights, and disclosure / notice. Each receives a verdict of Covered (green), Gap (yellow) or Conflict (red).

**5. Read the output.** The result is titled "Privacy Policy Check" and leads with a bottom line of POLICY UPDATE REQUIRED, ADVISABLE or NO UPDATE NEEDED. Sections follow for what's covered, what's missing, what conflicts, and timing. Every missing item explains why the gap matters, for a legal, reputational or consistency reason, and comes with suggested language.

**6. Schedule from the timing line.** If any gap is REQUIRED, it reads "Policy update should happen before this goes live." If the gaps are ADVISABLE, it reads "Can proceed; update at next policy refresh."